Individual streams for webinar attendees cannot be assumed when building on Zoom Webinars, since attendee streams may not be individual. The only streams confirmed as available in that product are those of panelists. This caution about Zoom Realtime Media Streams (RTMS), Zoom's service for real-time access to live media, is stated by the zoom-rtms skill in the partner-built Zoom plugin in the anthropics/knowledge-work-plugins repository.